**Reviewer says I have to set the `x-api-key` header myself. True?**

*I'm using an Anthropic SDK for Admin API calls, and my code never mentions a header or passes the key in.*

Your code can stay as it is. The default SDK client and the `ant` CLI pick the key up from `ANTHROPIC_API_KEY` automatically and attach it for you. The reviewer's assumption about the header is also too narrow: the Admin API accepts an API key either in `x-api-key` or as `authorization: Bearer`. SDK and CLI releases that send API version `2026-10-21` use `authorization: Bearer` for the key, so a test that asserts on `x-api-key` would fail with those releases. When you write raw HTTP requests, both headers are valid for an API key.